**Does reordering my tool list count as changing history?**

*I thought only `messages` mattered when replaying thinking blocks. My Python app on Claude Fable 5.1 adds a tool between requests and never touches old messages. Safe?*

It is not safe. The Claude API runs a prefix check on each thinking block you send back, and the block passes only while everything ahead of it is unchanged. That covers the system prompt and the tool list as well as every earlier message. To change tools, send a mid-conversation system message and leave `tools` alone.

The same rule explains how to store replies. Append each assistant turn exactly as returned, thinking blocks included, and never edit earlier turns between requests:

```python
messages.append({"role": "assistant", "content": response.content})
```